**`details.content` is an edited version of the exchange**

`details.content` returns a flagged message's stored request and response in the Safety Cases API (beta), with changes made by Anthropic. Treat it as an inexact copy:

| Original element | In `details.content` |
| --- | --- |
| Thinking blocks | Removed |
| MCP server tokens | Redacted |
| Some URLs | Cut to their host |
| An image or a document | Can be replaced with resized images or a placeholder |